`run_tests` is the slow tool in Anthropic's example Python loop for async tools on the Claude Messages API. When Claude calls it, the loop starts the tests and immediately replies with a running result, a `tool_result` whose `status` is `"running"`. Quick tools are treated differently: each gets a final result right away, even while the tests are still in progress. Whenever the loop answers calls, it also includes any late results that are ready (later results for calls first answered as running) in the same message.